**So our chat page is supposed to show Claude typing, but in PHP all the events land in one lump at the very end. No errors. Is the API not streaming?**

Look at your HTTP client first. When the Anthropic PHP SDK uses a buffering PSR-18 client, a `foreach` loop over a stream from `createStream` yields every event at once when the response completes, instead of incrementally.

There are two fixes. You can install Guzzle, which the SDK configures for streaming automatically when it is the discovered client. Or you can supply a streaming-capable PSR-18 client through the `streamingTransporter` request option:

```php
use Anthropic\RequestOptions;
use GuzzleHttp\Client as GuzzleClient;

$myStreamingClient = new GuzzleClient(['stream' => true]);
$client = new Client(
    requestOptions: RequestOptions::with(streamingTransporter: $myStreamingClient),
);
```